**Permission prompts for globs and `cd <project-dir> &&`**

Permission prompts in Claude Code were removed for two kinds of bash command in version 2.1.111, released April 16, 2026. The first kind was a read-only command containing a glob pattern, meaning a wildcard such as `*`. The second was a command starting with `cd <project-dir> &&`. The glob exemption was stated for read-only commands, as in this example:

```bash
ls *.ts
```